Before a support bot, coding agent or any other Messages API application goes live on `claude-opus-5-6`, its developers should decide how it behaves when the model refuses and configure something to fall back on. Which model the application used before makes no difference here. Anthropic lists this as "plan for refusals, and set up a fallback" among the steps that every Claude Opus 5.6 migration includes.